Every night, Hana's pipeline sends a mix of short and very long jobs to Claude. As the operations engineer, she worries that the long jobs fall under a tighter cap and will slow the run, so she is considering a separate queue for them.

Anthropic addressed this when the 1M-token context window became generally available for Claude Opus 4.6 and Claude Sonnet 4.6. It listed "Full rate limits at every context length" among the changes. Rate limits cap how much an account can send, and Anthropic said an account's standard throughput applies across the entire window. A long request to Opus 4.6 or Sonnet 4.6 therefore runs under the account's standard limits, just as a short one does. Hana can plan the nightly run around her account's standard throughput for both kinds of job.